Priya, a backend developer, wants help with her commits in Claude Code. A teammate told her to get the `commit-commands` plugin, but she has several plugin catalogs configured and wants to be sure she gets it from Anthropic's official one.

Anthropic's official plugin marketplace for Claude Code is called `claude-plugins-official`. A marketplace is a catalog of plugins, and this one lives in the `anthropics/claude-plugins-official` GitHub repository. To install from it inside a Claude Code session, Priya types the plugin's name, then `@`, then the marketplace's name:

```
/plugin install commit-commands@claude-plugins-official
```

The text after `@` is the marketplace name, `claude-plugins-official`, without the `anthropics/` owner prefix that the GitHub repository path carries. Any other plugin in the official catalog installs with the same pattern.